A person scanning a list of MCP tunnels can recognize a label like `"Production"` more easily than an ID like `tnl_01Hx9Kp2RtQvMn3sWbYdLcF8`. A tunnel can have such a label, between 1 and 255 characters long. A `null` in its place has two possible meanings: the name was not set, or it is withheld. In the `BetaOrganizationTunnel` object returned by the deprecated beta Archive Tunnel endpoint of the Claude Admin API, the label is `display_name`.